While wiring a weather dashboard's GitHub Actions jobs to the Claude API, a developer wonders what GitHub actually says about each run, and so what she can use to admit or exclude it.

In Workload Identity Federation (WIF), the workflow exchanges GitHub's signed identity token for a short-lived Anthropic access token, and an Anthropic federation rule matches against the claims in GitHub's token. Decoded, an example token looks like this:

```json
{
  "iss": "https://token.actions.githubusercontent.com",
  "sub": "repo:your-org/your-repo:ref:refs/heads/main",
  "aud": "https://api.anthropic.com",
  "repository": "your-org/your-repo",
  "repository_owner": "your-org",
  "ref": "refs/heads/main",
  "sha": "abc123...",
  "workflow": "CI",
  "actor": "octocat",
  "event_name": "push"
}
```

`iss` is GitHub's hosted issuer, and `aud` is the audience chosen when the job requested the token. `sub` combines the repository with the trigger context. The other claims, `repository`, `repository_owner`, `ref`, `sha`, `workflow`, `actor` and `event_name`, further describe the workflow run.